**My MCP server is running, and I want to plug it into Claude to try it out. We're on a Team plan and I can't seem to add it myself. Where do I start?**

The starting point is the Connectors directory at https://claude.ai/customize/connectors, where an MCP server gets added to Claude as a custom connector by its URL. Your plan explains the roadblock: on Team and Enterprise plans, an Owner adds the custom connector for the organization. If you can't add one yourself, ask an Owner of your organization to do it, and give them the server's URL so they can add it.